`eas-app-stores` is a skill in the Expo plugin for Claude that deploys Expo apps to the app stores with EAS, a service that the plugin's listing marks as paid. It covers building an app and submitting it to the iOS App Store, Google Play Store and TestFlight. Configuring the build and submit profiles in `eas.json` is also part of its scope.